Priya runs sales for a six-person software company. She already uses Claude for drafting, and she wonders whether the outreach tool her team works in can be connected to it, and where she would look to find out.

Her team's tool is lemlist, and lemlist has a listing in the Claude marketplace on claude.com, at https://claude.com/marketplace/plugins/lemlist. The listing's tagline states in one line what it is for: "AI agents find signals, enrich leads, enable outreach". That wording covers three jobs close to Priya's own work, namely finding signals, enriching leads and enabling outreach.

To get started, she opens the lemlist page in the Claude marketplace and selects "Add to Claude", an option that opens in a new tab.